**How to plan built-in browser and built-in tool settings in Claude Desktop on 3P**

These steps apply to Claude Desktop on 3P (third-party deployments). Every key named here is a managed-configuration key in the Capabilities category.

1. Decide whether the browser is available. The key is `builtinBrowserEnabled`, which the app calls "Allow the built-in browser".
2. Settle site access. `builtinBrowserDefaultDomainPolicy` holds the default site policy, `builtinBrowserAllowedDomains` the allowed sites and `builtinBrowserBlockedDomains` the blocked sites. These three and the key in step 1 also work with the Admin Console.
3. Consider cookies, codes and certificates. "Import cookies from other browsers" is `builtinBrowserDataImportEnabled`, and "One-time sign-in codes" is `builtinBrowserSignInCodesEnabled`. The sites that are allowed a client certificate, in the built-in browser and in preview panes, belong to `builtinBrowserClientCertificateHosts`. None of these three is badged for the Admin Console.
4. Review the tool settings. Use `builtinToolPolicy` for "Built-in tool policy", `disabledBuiltinTools` for "Disabled built-in tools" and `toolSearchEnabled` for "Enable tool search". All three work with the Admin Console too.
5. Pick a delivery route for each key. Unless a label on a key's reference entry says otherwise, it can go in an MDM (mobile device management) profile or the local configuration file, or a bootstrap server can return it. The Admin Console badge marks one more kind of deployment on top of those routes.

An organization that relies on the Admin Console finds seven of these ten keys badged for it. The three keys from step 3 are the ones to plan through an MDM profile, the local file or a bootstrap server.